`aws-external-anthropic` is the SigV4 service name for Claude Platform on AWS, and it fills the last slot of cURL's `--aws-sigv4` value, whose format is `aws:amz:<region>:<service>`. The region slot has to match the region in the endpoint URL. For an endpoint in `us-west-2`, the value is:

```text
aws:amz:us-west-2:aws-external-anthropic
```

Getting the region or the service name wrong yields a generic signature-rejection error, with no specific diagnostic.